`web_fetch_20250910` is a web fetch tool type in the Claude Messages API. It is declared in the `tools` array with `type: "web_fetch_20250910"` and `name: "web_fetch"`, the name used in `tool_use` blocks. Ten more fields are optional: `allowed_callers`, `allowed_domains`, `blocked_domains`, `cache_control`, `citations`, `defer_loading`, `max_content_tokens`, `max_uses`, `strict` and `url_sources`. A declaration with none of them set is this short:

```json
"tools": [
  {"type": "web_fetch_20250910", "name": "web_fetch"}
]
```